A developer who wants several parts of a Claude prompt cached independently can mark each part without paying extra for the marks. The bill under prompt caching is set by the content: tokens written to the cache, tokens read back from it, and uncached tokens charged as ordinary input. The number of markers is not a billing item. These free markers are called cache breakpoints, and each one is set by putting `cache_control` on a content block.